**Hooks in an untracked or git-ignored `.claude/settings.json`**

Hooks kept in a `.claude/settings.json` file that git ignores or doesn't track may not be runnable in every kind of Claude Code session. Since version 2.1.361 (January 6, 2027), Claude Code has flagged the problem with a warning at start-up. The sessions this warning concerns are those started with `--worktree`.